**Q: My project barely has unit tests. Does that mean Claude Code has no way to check its own work?**

A check doesn't have to be a unit test. Almost anything works as long as Claude can read the result:

- A test file
- The exit code of a build
- A linter
- A script that diffs output against a fixture
- A browser screenshot placed next to the mockup

When your repo already has one of these, put the command that runs it in `CLAUDE.md`, the file Claude Code loads into every session. That command is the single most useful line the file can hold. For a project that typechecks, it might be:

```markdown
# Commands
- Typecheck: pnpm tsc --noEmit
```